**Q: We want a custom look, so I assumed the Zoom Video SDK was the obvious choice. Our users will still enter a meeting number and password, though. Is Video SDK fine for that?**

No. The "Custom Meeting UI (Web)" guide in the Zoom plugin, a partner-built plugin in anthropics/knowledge-work-plugins, says not to use the Video SDK in two situations. The first is when the requirement is specifically a Zoom meeting. The second is when the user expects Meeting SDK auth, meeting numbers, passwords, ZAK/OBF rules or webinar behavior. Meeting numbers and passwords are both on that list, so your case is ruled out. The guide points this kind of project to Meeting SDK Component View, which allows custom placement and styling around the Zoom meeting UI, and reserves the Video SDK for non-meeting custom session products.